**Reporting rules on the Research Desk**

The Research Desk is an equity research desk that participants build in an SEC agents workshop for Claude Managed Agents, published in Anthropic's GitHub repository anthropics/cwc-workshops as unmaintained sample code that takes no contributions. Behind a self-hosted web console, a head of research agent talks with the user and sends out one filing analyst for each ticker. The dispatch goes through a custom tool fulfilled by the server of the app, which is written in Next.js and TypeScript. Analysts delegate to sub-agent specialists, an outcome rubric grades each analyst, and what they learn is written to a shared memory store. Filings are read with `edgartools`, the system's only Python, which runs in the agents' sandbox.

The workshop's `edgartools-sec-data` skill sets rules for how figures from those filings are reported. The first concerns units. Values in the financial statements typically arrive as raw USD, so they are divided with `value / 1e6`, reported in millions and labelled. The second concerns provenance: a number is always accompanied by the form, fiscal period and filing date of the filing it came from. The third concerns gaps. When a figure is missing or ambiguous in the XBRL data, the agent states that fact rather than supplying an estimate.

Revenue has an additional rule. The agent presents segment and geography revenue together with the consolidated figure and draws attention to two things. One is any region or segment whose year-over-year movement exceeds roughly 20%. The other is any customer-concentration disclosure, which filings usually phrase as "one customer accounted for X% of revenue".